The workflow of the Claude API's citations feature has three stages. First, you provide PDF, plain text or custom content documents and set `citations.enabled=true` on each one. Second, the API processes the documents by chunking them, which means dividing them into the smallest units that can be cited. Third, Claude responds with citations that reference specific locations in those documents to support its claims.